**Pushed authorization request: contents and markers**

The pushed authorization request is how your back end passes approval details to `auth.claude.com` for Linked billing, a beta feature of Claude Platform OAuth. It carries:

- your app's client ID and a client assertion (a JWT)
- the customer's user profile ID
- the scope
- your registered redirect URI
- the `state` value
- a code challenge made from the PKCE code verifier

Two more fields mark it as a Linked billing request:

```json
"connection_type": "organization_shared",
"connection_auth_target": "platform"
```